The Zoom plugin's Meeting SDK Electron architecture guide, part of Anthropic's knowledge-work-plugins GitHub repository, names five core layers of the Electron wrapper for the Zoom Meeting SDK:

- the `zoom_sdk` bootstrap/auth wrappers
- a meeting service facade
- feature controllers
- settings service/controllers
- optional modules

The guide presents these layers under its general description of the wrapper as a service + controller + event callback model.